**Walkthrough: one stream in the `anthropic` Rust crate, from request to drop**

This walkthrough follows a program that reads a stream with Anthropic's Rust SDK, and notes which rule in the CLAUDE.md of anthropics/anthropic-sdk-rust applies at each stage.

**Sending.** A function in the crate returns the narrowest error it can fail with. For a function that sends a request, that error is `CallError`.

**Reading.** The program reads the stream with `try_next().await?`. The same pattern applies to `auto_pager()` and `pages()`, and all of them are also `Stream`s. A function that reads a response returns `StreamError` or `BodyError`, and one that only parses returns `ParseJsonError`. These types and `CallError` all convert into `anthropic::Error`.

**Asking for a cost.** Extra work is requested at the call, and `accumulate()` is the example that the rules give. Whatever clones or buffers says so in its docs.

**Meeting an error event.** If the stream carries an error event, it is an `ErrorEvent`. The program cannot ask it for `status()`, which it lacks, but `kind()` follows its code or type. According to CLAUDE.md, this replaces the shared rule that such an event never gets the class for a status.

**Reusing the reply.** A reply, meaning the model's message, goes back into a request as it came. A reply that does not fit its type is an error, since a helper does not clean up, guess or repair unless its docs say so.

**Stopping early.** Dropping the stream cancels it.